The Engineering plugin for Claude supports work on architecture decisions, according to its page in the Claude plugin marketplace. Its example prompt is "Draft an ADR for migrating our monolith to microservices". ADR stands for architecture decision record, a document that captures a design choice. In this example the choice is a move from a monolith, one single application, to microservices, a set of smaller separate services.